Before shifting traffic to the Anthropic-operated Claude API on Google Cloud, a company should list what was granted specifically to its current Anthropic organization. Two items deserve a check: admission to any beta restricted to selected organizations, which the new organization needs in its own right, and a Zero Data Retention arrangement, which stays with the old organization. Neither transfers, because Claude Models on Google Cloud (Anthropic managed) runs under a separate organization that is created at setup.